Two tickets landed in the same sprint at a pet-insurance comparison site. One Java service had to start reaching Claude through Amazon Bedrock. Another had to send its Claude traffic through the company's own networking code. The developer assumed that both meant swapping one build line for another.

Only one of them does. In the Anthropic Java SDK, a cloud platform artifact is an addition. It is installed next to the base `anthropic-java` dependency, at the same version, because `anthropic-java` provides `AnthropicOkHttpClient`:

```kotlin
implementation("com.anthropic:anthropic-java:3.27.0")
implementation("com.anthropic:anthropic-java-bedrock:3.27.0")
```

A completely custom HTTP client is a replacement. There, `anthropic-java` comes out and `anthropic-java-core` goes in. That artifact holds the core SDK logic and doesn't depend on OkHttp, the library behind the default client. The developer then writes a class implementing the `HttpClient` interface and constructs `AnthropicClientImpl` or `AnthropicClientAsyncImpl` with it.